Many everyday tools connect to Claude, but many others do not, and Anthropic names internal dashboards, legacy systems and vendor portals as examples. Reaching these calls for working through the browser itself, seeing the current page, following links, moving from page to page, reading and entering text and completing forms, all under the user's existing logins. Anthropic's product for this is Claude in Chrome.